Someone who keeps books in QuickBooks Online or Xero and wants to do that work inside Claude can find a plugin for the purpose in the Claude plugin marketplace. Both accounting products are named in its listing, which presents bookkeeping within Claude as the plugin's function. The plugin is called NumbersGame.